**Code review: hardening values for the MCP tunnel Helm chart**

A pull request changes the `values.yaml` of a Claude Platform MCP tunnel (research preview) that was installed with Anthropic's Helm chart, version 2.1.0. The author turns on egress restriction, tries to override `listen_addr` under `gateway.config`, and proposes this rollout:

```yaml
networkPolicy:
  egress:
    enabled: true
```

```bash
helm upgrade mcp-tunnel \
  oci://us-docker.pkg.dev/anthropic-public-registry/charts/mcp-tunnel \
  -n mcp-tunnel --reuse-values
```

**Egress.** Enabling the policy is only half of the change. Fill `networkPolicy.egress.mcpServers` with CIDR ranges or pod label selectors that match the upstream MCP servers. The connection from cloudflared to the tunnel edge does not belong in that list, since `networkPolicy.egress.cloudflaredEgressCIDRs` governs it. Nothing needs adding for inbound traffic: `networkPolicy.ingress.enabled` defaults to `true`, which denies ingress to the proxy pod.

**Proxy override.** Drop the `listen_addr` edit. Keys under `gateway.config.*` do reach the proxy configuration file, which is how `upstream.allowed_ips`, `upstream.tls` and `log_level` are tuned. However, `listen_addr` is one of three fields, along with `tls.cert_file` and `tls.key_file`, that the chart sets on every render, so the override has no effect.

**Missing version.** The command has no `--version`, so Helm could fetch a newer chart without anyone choosing it. Pin it on every upgrade.

**Reused values.** Replace `--reuse-values` with a full values file. Helm's deep merge can leave a removed route in place without reporting anything.

The corrected rollout is:

```bash
helm upgrade mcp-tunnel \
  oci://us-docker.pkg.dev/anthropic-public-registry/charts/mcp-tunnel \
  --version 2.1.0 \
  -n mcp-tunnel \
  -f values.yaml
```